**I just installed Anthropic's HR plugin and I'm not sure how the recruiting part kicks in. I assume I can simply ask something like "how many candidates" and it applies by itself. Is that right?**

Yes. The `recruiting-pipeline` skill in the human-resources plugin from Anthropic's anthropics/knowledge-work-plugins repository is a skill, which Claude uses automatically when relevant, unlike the plugin's slash commands that you invoke explicitly. Its description names four trigger phrases: "recruiting update", "candidate pipeline", "how many candidates" and "hiring status". It also applies when the user discusses sourcing, screening, interviewing or extending offers, so a conversation about any of those four hiring activities fits the skill even when none of the quoted phrases appears.